A crossword publisher generates clue hints one at a time while an editor waits. To prepare a whole puzzle book, the developer switches to submitting everything as a single bulk job with the same AWS role, and the submission is refused.

Claude Platform on AWS authorizes synchronous and batch inference with different AWS IAM actions. The role has `CreateInference`, which covers `POST /v1/messages` and nothing else. Submitting a message batch with `POST /v1/messages/batches` needs `CreateBatchInference`. If the tool also measures prompts with `POST /v1/messages/count_tokens`, that route maps to a third action, `CountTokens`. A role that does all three jobs holds these actions:

```text
aws-external-anthropic:CreateInference
aws-external-anthropic:CreateBatchInference
aws-external-anthropic:CountTokens
```

The shared `/v1/messages` path prefix does not mean shared permission, so each of the three routes has to be granted by its own action.